A paralegal already keeps notes about his employer in a file in his home folder and is puzzled that setup asks him about the company anyway. That is by design in the product-legal plugin from Anthropic's claude-for-legal repository. Its cold-start-interview skill builds a fresh professional profile from the user's answers. It tells Claude not to pre-populate the interview from `~/CLAUDE.md`, `~/user.md`, personal Claude history, other conversations or other personal memory.

The only inputs are typed answers and documents the user points at or pastes in. If the paralegal wants details from his notes included, he can paste them.

When something relevant came up earlier in the same conversation, such as the company's name, Claude asks before using it. The orientation states the rule directly: "Nothing gets folded into your configuration unless you type it or approve it."